**Will a signing key rotation invalidate the checkpoints we've archived?**

*We store checkpoints from the Access Transparency transparency log long term. In other systems, rotating keys has broken our old signatures.*

A planned rotation won't. The log (beta, read through the Claude Compliance API) serves its verification keys in-band: the verifier keys endpoint returns the public keys used to sign checkpoints, the statements that commit to the log's history.

When Anthropic carries out a planned rotation, the incoming key joins that list ahead of its first signature, and the previous keys remain on it. The checkpoints you've already saved can therefore still be verified after the change.